**The Google Cloud project as the access boundary for workers**

The project is the unit of access for self-hosted Claude Managed Agents (beta) workers on Claude Models on Google Cloud (Anthropic managed). A worker holds `roles/claude.user` on the project, and the role covers every workspace inside it. Give each team that needs separate access a project of its own. Doing so also means that the team has its own Anthropic organization.